An expense app sorts receipts into categories with Claude Sonnet 4.6. Long ago its developer turned the randomness down so that similar receipts would get the same label more reliably. Now the app is due to move to Claude API version `2026-10-21`, and the developer is looking for the setting that does the same job.

There is none. Version `2026-10-21` removes `temperature`, `top_p` and `top_k`, and sending one produces a 400 error. Claude Sonnet 4.6 accepts non-default values, so a request that lowered `temperature` for steadier output loses that effect and samples at the default of 1.0.

Two options remain. The developer can stop sending the parameter and accept default sampling, or keep that one request on `2023-06-01`. Without an SDK, the second choice means continuing to send this header on the categorizing call:

```text
anthropic-version: 2023-06-01
```